The Usage and Cost Analytics API was announced by Anthropic in the Claude changelog on October 29, 2026, as available in beta. The changelog entry listed it for two account types, Enterprise and API. Its job is to report token usage and cost, and it does so for Claude Console organizations and Claude Enterprise organizations through one shared set of endpoints.